Lucia runs a florist's online shop and advertises on both Google and Bing. One morning she wants to know what each Google keyword cost last week, and that afternoon she wants the same kind of view for her Bing ads.

The Windsor.ai for Search Ads plugin in the Claude marketplace has one skill for each platform. The `google-ads` skill analyzes and manages Google Ads through Windsor.ai. It is meant for questions about Google Ads performance, such as pulling campaign, ad group or keyword metrics like cost, impressions and clicks. The `microsoft-ads` skill does the same for Microsoft Advertising, also called Bing Ads, pulling live campaign, ad group, keyword or ad metrics such as spend. Lucia's morning question matches `google-ads`, and her afternoon question matches `microsoft-ads`.